**When not to reconnect an SSH session in Claude Desktop**

Suppose a remote machine accepted your earlier SSH connections, nobody has changed it since, and Claude Desktop now refuses the key that it presents. In that case, stay disconnected. Rebuilding or reinstalling a machine would explain a new key, and without such a change the other known explanation is something intercepting the connection. The key in question is the machine's SSH host key, and Desktop flags it with messages such as `<host>’s host key has changed` or `Host key changed or not trusted`.